**Q: How do I say "this field may be empty" in a strict tool's schema on Claude Sonnet 5.6? And can I change it while chats are in progress?**

Express it with standard JSON Schema. When you use structured outputs or strict tools (`strict: true`) on Claude Sonnet 5.6, most keywords outside the JSON Schema standard get a 400 error, so strip them out. Where a field used `nullable`, write an `anyOf` whose branches are the field's original schema and `{"type": "null"}`:

```json
{ "anyOf": [{ "type": "string" }, { "type": "null" }] }
```

Be careful with live chats. A change to a tool's schema partway through a conversation is treated as an edit, and Claude Sonnet 5.6 returns errors for edits to earlier turns by default.